A member of a Claude Team or Enterprise organization whose role is below Owner can't read or change the custom instructions that Claude follows for the whole organization. Access starts at the Owner role and includes Primary Owners. These restricted settings are the organization instructions, and setting them up, viewing them, and editing them all require Owner or higher.